**Q: My understanding is that everyone who adds Order by Cash App to Claude gets an interactive ordering screen in the chat. Correct?**

Not everyone does, because that feature comes with a condition. Order by Cash App, the local food ordering plugin in the Claude marketplace, opens an interactive ordering view right in the chat only on clients that support it. The plugin's listing puts it this way: "On clients that support it, an interactive ordering view opens right in chat." Whether the view appears therefore depends on the client being used for the Claude conversation.